**Reading jump host or `ProxyCommand` output in Claude Desktop**

When Claude Desktop reaches a remote machine through an intermediate jump host or a `ProxyCommand` and that step fails, the output it produced is the first thing to read. **View details** on the error displays it. A terminal test with `ssh` on your computer comes next, if the output leaves the cause unclear. The two messages that call for this sequence are `Check the proxy or jump host for <host>`, shown with the real machine name, and `Proxy or jump host didn’t connect`.